On a Linux SSH host with `vm.overcommit_memory` at `2`, Claude Code may fail to start with Claude Desktop 18.57950.2 or later, and Claude Desktop makes it reserve less memory by setting `BUN_JSC_structureHeapSizeInKB=524288`. Administrators who use a launcher on such a host have to make sure that it forwards this variable. Where the launcher finds Claude Code on its own or starts a separate copy, the order matters: add the variable to the launcher first, and update that copy of Claude Code afterward.